The chief operating officer of a mid-sized asset manager has to brief his investment heads on what Claude could take on for them, and he wants a short, concrete list.

The portfolio management and deals chapter of Anthropic's guide "The AI Investment Firm" names five main use cases for portfolio managers and deal partners. The first is generating a morning brief ranked by exposure, which a scheduled task compiles overnight. The second is answering questions about positions and portfolio companies. Third comes running what-if scenarios in the analyst's model, meaning the Excel file the analyst maintains. Fourth is checking diligence files for completeness before an idea or deal goes to committee. The fifth is creating dashboards on demand from the firm's connected data. Those five items give him an agenda for the meeting.